"Make slow tools faster" groups three changes that an application can make around a Claude API agent's tools. Caching stores the results of lookups that repeat, so they can be reused. Timeouts limit how long the loop waits on a tool. Moving a tool off the critical path, meaning the chain of steps that the task actually waits for, removes it from the wait, though only where the task allows it. All three are made in the application's own code.